**I have a one-off backfill: relabel a huge archive of support tickets with Claude. Should I open as many parallel workers as my rate limit allows?**

Not from the first minute. The Claude API has ramp limits, which cap how fast your organization's token usage on a model can grow, so a sudden flood can earn 429 errors while you're still under your token rate limits. Start bulk or scheduled jobs at a low rate and spread the requests evenly rather than sending everything at once. Another route is the Message Batches API, which isn't subject to ramp limits. It does have rate limits of its own, including a requests per minute limit and a cap on batch requests in the processing queue.